Two people recently started a company and are building their first product with Claude. They want to hear how other founders have done it and to spend time working on their own machines alongside Anthropic staff. A friend who is an engineer at a large bank asks if he could join them.

The event that fits the two founders is Extended, the second event that Anthropic added to its Code with Claude developer series. Extended features founder stories, builder deep-dives, and laptops-open workshops from Anthropic's Applied AI team. Its audience is narrow: Anthropic says it is just for independent developers and early-stage founders. The friend, as an employee of a large company, falls outside that description. Code with Claude itself is designed for software developers, engineers, and technical leaders who are building with AI.